**Q: We run Nuxt 3. My understanding is that the Zoom Video SDK should be loaded through a client-only plugin. Is that correct?**

Yes. The framework-integrations guide in the Zoom plugin for Claude (anthropics/knowledge-work-plugins) says the Video SDK must run client-side, and for Nuxt 3 it shows a client-only plugin file, `plugins/videosdk.client.ts`. The plugin uses `defineNuxtPlugin` and returns `provide: { zoomVideo: ZoomVideo }`:

```typescript
// plugins/videosdk.client.ts
import ZoomVideo from '@zoom/videosdk';

export default defineNuxtPlugin(() => {
  return {
    provide: {
      zoomVideo: ZoomVideo,
    },
  };
});
```

A page then retrieves the SDK from `useNuxtApp()` under the name `$zoomVideo` and calls `$zoomVideo.createClient()` on it:

```vue
<!-- pages/video.vue -->
<script setup>
const { $zoomVideo } = useNuxtApp();

// Use $zoomVideo.createClient() etc.
</script>
```